The "from any IP address" checkbox is the lockout safeguard that Anthropic recommends for IP allowlisting (beta). Its label is **Allow admins to access this settings page from any IP address** in the Claude Console and **Allow owners to access this settings page from any IP address** in claude.ai. When it is selected, an admin (an owner in claude.ai) can fix the list from anywhere. The downside: an attacker who compromises an admin's or owner's session could update the allowlist from a remote location.